Two teams plan to leave Claude Fable 5.1 or Claude Mythos 5.1 for the 5.2 versions. The first wrote its own Claude API loop, which changes the system prompt, tools, or history mid-conversation, so it needs to test before the switch: Claude Fable 5.2 and Claude Mythos 5.2 return a 400 error when content ahead of a thinking block has changed. The second team has its requests built by the Claude Agent SDK, and the prefix check changes nothing for it. The same holds for Claude Code, claude.ai, and Claude Managed Agents.